**Will the live Postgres tests leave junk in my database?**

*So I'd like to try the Claude Agent SDK for Python's Postgres session store tests against a dev database I already use for other things. I'm a bit wary, though. Am I going to be deleting leftover tables afterward?*

You shouldn't need to. Every run of `tests/test_example_postgres_session_store.py`, the live tests for the reference adapter `PostgresSessionStore`, creates its own table with a random suffix in its name and `DROP`s that table on teardown. The target database is left clean. The database in question is whichever one `SESSION_STORE_POSTGRES_URL` points to. These tests run only against a real Postgres server, and they skip automatically if that variable is unset.